An engineering manager is choosing tooling for a team whose members handle different stages of work on Fastly. One writes code, another tries applications on a laptop, and a third looks after the live services. He asks whether a single add-on for their coding agent can reach all three.

According to Fastly's listing in the Claude plugin marketplace, the Fastly Agent Toolkit covers the full Fastly development lifecycle. That range begins with writing and linting VCL code. It continues through running Fastly Compute applications locally. It also takes in managing services, caching, security and deployment, which is done via the Fastly CLI and API. The toolkit is made of six skills that are installed individually, so each team member can add the ones that fit their part of the work.